**Q: I raised Maximum session length in Claude for Government so people would stay signed in longer, but those already logged in don't seem to benefit. Bug?**

That is the expected behavior. Raising **Maximum session length**, or removing it altogether, applies to new sign-ins only, so members receive the longer limit the next time they sign in. Tightening works differently. If you lower the maximum, or set one for the first time, the change also reaches members who are already signed in. It isn't necessarily instant for them: it can take up to one idle timeout period, the duration governed by the **Session idle timeout** setting, to reach their existing sessions.